**Is Claude suitable for reading MRI or CT scans?**

*I'm an experienced backend developer scoping a health app on the Claude API. Where is the line for medical pictures?*

Claude can analyze general medical images, but it is not designed to interpret complex diagnostic scans, and CTs and MRIs fall in that category. Whatever it says about a medical image should not be considered a substitute for professional medical advice or diagnosis. The caution extends beyond healthcare: always review and verify Claude's image interpretations carefully, above all when the stakes are high. For a task that requires perfect precision or involves sensitive image analysis, use Claude only with human oversight, so plan a reviewer into that part of your app.